In the summer of 2024, a graduate student in economics wondered whether a phone app would give him a weaker assistant than he could get elsewhere. He used Android and did not want to settle for a cut-down model. When Anthropic launched the Claude Android app on July 16, 2024, it said the app brought Android users the power of Claude, including Claude 3.5 Sonnet. At that time Anthropic called Claude 3.5 Sonnet "our most powerful model." That description belongs to the July 2024 launch and reflects Anthropic's lineup on that date. So the student's question had a clear answer at launch: the Android app included access to Claude 3.5 Sonnet.